Published runs from Anthropic supply measured expectations for Claude API cost-optimization levers, and those measurements are directional. They indicate which way a lever moves cost and roughly by how much. They are not guarantees for any particular application. A savings number becomes true for a given project only after the change has been validated on that project itself.